**Q: All I want is a rough read on whether my Claude prompt could be tighter. Do I have to sit through the entire `/claude-api prompt-audit` process, report and everything?**

No. The `/claude-api prompt-audit` subcommand has more parts than a quick question needs. One part is a read-only review of the prompt text against its patterns, which costs nothing in API calls. Beyond that, it includes billed checks, and it can produce a full report and a diff.

For "can this be shorter or cleaner?", the unbilled, read-only review is enough. That's how the `/claude-api latency-optimize` workflow uses it: it reads the prompt, asks you nothing, runs none of the billed checks, and skips the full report and the diff. You get a brief account of where each finding is, which pattern it matches and what to do about it.